A startup generates tutorials from open-source projects. Its agent can only look at files, with no shell and no editing, so the founder assumes that any public GitHub project is safe to attach.

A small tool set does not remove this risk. On Claude Managed Agents (beta), a mounted GitHub repository is a concern whichever tools the agent holds. An agent that has the `read` tool loads skills from the repository's `.claude/skills` directory and takes them as agent instructions. No review step sits between the mount and that loading, so whoever can write to the directory can write instructions for the tutorial agent.

The recommendation is to mount only repositories you trust. For the startup, that means deciding which projects it trusts before mounting them, and not accepting whatever repository a visitor names.